**Q: If I remember correctly, the Zoom Rooms location structure is updated with PUT rather than PATCH. Can you confirm?**

That is correct. The Zoom Rooms API exposes the location structure at `/rooms/locations/structure`, with one call to read it and one to update it:

```http
GET https://api.zoom.us/v2/rooms/locations/structure
PUT https://api.zoom.us/v2/rooms/locations/structure
```

Reading is operation `getZRLocationStructure`, and updating is operation `updateZoomRoomsLocationStructure`. The path contains no location ID. An individual location's profile and settings are handled differently, since those are updated with `PATCH` on paths containing `{locationId}`. These methods are listed in `rooms.md`, the Rooms endpoint inventory in the Zoom plugin of the anthropics/knowledge-work-plugins repository.